**Getting `409 memory_path_conflict_error` from `memories.create` when my seeding job reruns. What's the right way to handle it?**

That error means a memory already exists at the `path` you asked for. In Claude Managed Agents (beta), CreateMemory (`POST /v1/memory_stores/{memory_store_id}/memories`, SDK method `memories.create`) creates a text document at a path, and it returns `409` when the path is occupied, which is what your second run hits.

The error includes `conflicting_memory_id`, the ID of the memory holding that path. Your job can skip the item, choose a different path, or pass that ID to UpdateMemory to replace the text:

```http
POST /v1/memory_stores/{memory_store_id}/memories/{memory_id}

{"content": "Refreshed seed text"}
```

Both requests use the `agent-memory-2026-07-22` beta header.